**Questions and answers: building a usage display with the Claude Agent SDK for TypeScript**

*Can I show context usage without extra token-count calls?*
Yes. Version 0.3.257 gave `Query.getContextUsage()` a `detail` option. With `'summary'`, the answer comes from the last response's usage and local estimates, and the per-category token-count API calls are skipped. Omitting the option gives `'full'`, the default.

*How do I show thinking tokens separately?*
Read `thinkingTokens` from `ModelUsage`, the per-model usage type. Version 0.3.257 added it, and it is a subset of `outputTokens`. Output other than thinking is the difference:

```ts
const nonThinking = usage.outputTokens - usage.thinkingTokens; // usage: ModelUsage
```

*Why did older runs record zero thinking tokens?*
Before the fix in 0.3.257, `usage.output_tokens_details.thinking_tokens` on result messages reported 0 instead of the session's real count.

*How can the display say what a cost figure is based on?*
Use `modelUsage[*].costBasis`, added in 0.3.246. For each model it reports which price table produced `costUSD`, as one of `'list'`, `'managed'` or `'unknown'`. Because the field is per model, label each row individually.

*Why does `rate_limit_event` arrive repeatedly while a limit is exceeded?*
That repetition is intended. Version 0.3.260 changed the event to also re-emit during an exceeded window on repeat 429 responses, at about one event per 30 seconds for each limit window. The purpose was to let stream consumers refresh rate-limit state that had gone stale. A display should update its existing banner on each event and avoid stacking a new alert every time.